**Decision guide: covariates, model assumptions and reporting**

FDA-Clinical-Protocol-Template.md is a suggested format for NIH-funded Phase 2 and 3 trials run under an Investigational New Drug (IND) or Investigational Device Exemption (IDE) application. It is an asset of the clinical-trial-protocol skill in Anthropic's GitHub repository anthropics/healthcare. Within its Section 9, Statistical Considerations, sample size (9.2) and populations (9.3) come before 9.4 Statistical Analyses, where 9.4.1 General Approach and 9.4.2 Analysis of the Primary Efficacy Endpoint(s) raise these decisions.

**Where will covariates be specified?** Section 9.4.1 suggests indicating whether they are pre-specified in the protocol or later in a Statistical Analysis Plan (SAP).
- If they go in the protocol, 9.4.2 asks for the covariates and factors in the model, the rationale for the covariates, and how they will be selected to achieve a parsimonious model.
- If the decision is deferred to the SAP, 9.4.2 asks for a note saying so.

**Which procedure analyzes each primary endpoint?** The protocol describes it. Multiple regression, repeated measures mixed models, logistic regression and Analysis of Covariance (ANCOVA) are the listed examples.

**Will assumptions be checked?** At the general level, 9.4.1 suggests stating whether assumptions underlying the procedures, such as normality, will be checked, and whether corrective procedures such as transformation or nonparametric tests will be applied. At the endpoint level, 9.4.2 wants the details of checks required for certain analyses, mentioning proportional hazards, transformations and, when appropriate, nonparametric tests.

**How will results appear, and for whom?** Options given as examples are adjusted means (least-squares means, LSMEANS) with standard errors, odds ratios with 95% confidence intervals, prevalence rates and number-needed-to-treat. The populations analyzed are those discussed in Section 9.3.